A command-line study helper reads lecture handouts from a student's disk. The PDFs aren't hosted anywhere, and the developer wants answers with page references in a single request.

With Claude API citations, a local PDF can travel inside the message as base64 data. In the Python SDK, encode the file's bytes, place them in a `document` block with media type `application/pdf`, enable citations, and follow it with a `text` block holding the question:

```python
import base64
import pathlib
import anthropic

client = anthropic.Anthropic()

pdf_base64 = base64.standard_b64encode(
    pathlib.Path("/path/to/document.pdf").read_bytes()
).decode()

response = client.messages.create(
    model="claude-opus-5-6",
    max_tokens=1024,
    messages=[{
        "role": "user",
        "content": [
            {
                "type": "document",
                "source": {
                    "type": "base64",
                    "media_type": "application/pdf",
                    "data": pdf_base64,
                },
                "citations": {"enabled": True},
            },
            {"type": "text", "text": "Summarize this document."},
        ],
    }],
)
```

The API extracts the handout's text and chunks it into sentences.